A training coordinator is collecting good examples for a workshop on Claude for PowerPoint. He asks IT to pull a colleague's full conversation, both questions and answers, from the company's telemetry store.

IT can supply only part of it. Claude for M365 can send spans (trace records) to a custom OpenTelemetry collector, for Claude Enterprise organizations and direct-provider deployments. With the standard collector setups, a session rebuilt from those spans shows each turn's prompt, the tool inputs and outputs, and document URLs, but it does not include the text of Claude's replies.

A collector delivered by an administrator-managed settings document, such as the one Claude for Government delivers, follows different rules: the add-in includes only the content categories the administrator selected. On a standard setup, the coordinator has to get the wording of Claude's answers some other way.